**Q: We run Kubernetes. For Claude apps gateway on EKS, do I pass secrets as env vars the way the ECS setup does?**

The EKS track of the AWS example uses files instead. Mount `gateway.yaml` from a ConfigMap, mount the secrets as files at `/secrets`, and point to them with `${file:/secrets/...}` references:

```yaml
store:
  postgres_url: ${file:/secrets/postgres-url}
```

The JWT key and OIDC client secret follow the same pattern, as `${file:/secrets/jwt-secret}` and `${file:/secrets/oidc-client-secret}`. You have three ways to populate the Kubernetes Secrets. External Secrets Operator can source them from AWS Secrets Manager, the Secrets Store CSI driver's AWS provider can do the same, or you can create them yourself with `kubectl`. Treat all this as a working example to adapt, since it isn't a supported production deployment.